`anthropic.BetaManagedAgentsAgentToolset20260401Params` is the Go SDK's beta struct for configuring the agent toolset of Claude Managed Agents, and it works at two levels. `DefaultConfig` contains the toolset's default settings, among them `PermissionPolicy`. `Configs` contains settings for particular tools, such as web fetch and web search. A pointer to the struct is passed as `OfAgentToolset20260401` in the agent's `Tools` list.

```go
toolset := &anthropic.BetaManagedAgentsAgentToolset20260401Params{
    DefaultConfig: anthropic.BetaManagedAgentsAgentToolsetDefaultConfigParams{
        PermissionPolicy: anthropic.BetaManagedAgentsAgentToolsetDefaultConfigParamsPermissionPolicyUnion{
            OfAuto: &anthropic.BetaManagedAgentsAutoPolicyParam{},
        },
    },
    Configs: []anthropic.BetaManagedAgentsAgentToolConfigParamsUnion{
        {OfWebSearch: &anthropic.BetaManagedAgentsWebSearchToolConfigParams{Enabled: anthropic.Bool(false)}},
    },
}
```